Two changes turn the `docker/` self-hosted sandbox demo in Anthropic's claude-quickstarts repository into a version with persistent memory. Memory download and sync are handed to `EnvironmentWorker` from the Python SDK, which runs inside the container, and the environment key that the host polls with is kept out of containers entirely. The result of adding both is the docker-memory demo.